# Design note: one MessageDisplay hook for terminal and Agent SDK use

**Goal.** We want a single Claude Code `MessageDisplay` hook, the event that replaces assistant text on screen, to strip markdown both in interactive terminal sessions and in our Agent SDK application.

**Call pattern, interactive.** The hook runs during streaming, once for each batch of newly completed lines, and its replacement text is rendered where those lines would have gone. The number of calls depends on the message: several for a long one, possibly one for a short one.

**Call pattern, non-interactive.** Agent SDK queries and `claude -p` runs call the hook once per assistant message, after the message is complete. The relevant input fields then look like this:

```json
{
  "hook_event_name": "MessageDisplay",
  "index": 0,
  "final": true,
  "delta": "Here is the plan:\n1. Run the tests.\n"
}
```

Here `index` is the batch's zero-based position, `final` marks the message's last batch, and `delta` holds the text, which in this mode is the whole message.

**Decisions.**

1. The transform accepts a `delta` of any size, from a few lines to an entire message.
2. Anything that needs the full message collects `delta` text per `message_id` until `final` is `true`. The accumulated text is the same in both modes.
3. The hook makes no assumption about how lines are grouped into batches.

**Non-goals.** This hook can't alter the conversation. Claude and the transcript retain the unmodified message, and anyone using verbose mode sees the original markdown. The feature changes rendering only.